Setup repairs are two procedures for a Claude Enterprise MCP tunnel, the connection that lets claude.ai members use private Model Context Protocol (MCP) servers. The first is to run setup again. The second is to revoke a certificate authority (CA) that is unused. In a typical install, the `setup` component creates the CA that signs the proxy's server certificate and adds it to the tunnel with a setup token.